For a weekly dashboard, a data analyst at an insurance broker keeps a table of identifiers for each code-scanning project and each reported issue, and his script pulls updates by matching on them. After his company's projects were migrated, the stored values no longer match what the API returns.

The reason lies in the retirement of the earlier version of Claude Security. The Claude changelog entry dated November 23, 2026 says moved projects and findings have new IDs in the API. The findings themselves were copied to the latest version with their status, but under different identifiers. The change covers both kinds of record, so he has to replace the old project IDs and the old finding IDs in his table with the new ones.